Tomasz, a backend developer on Linux, keeps his home folder tidy by redirecting application data through shell variables. After installing Claude Code he looks in `~/.local/share/claude/versions/` and finds nothing, although `claude` runs.

The Claude Code install on macOS and Linux honors four environment variables when they are set in the shell, and each one moves one destination:

| Variable | New location | Default it replaces |
| :- | :- | :- |
| `XDG_DATA_HOME` | `$XDG_DATA_HOME/claude/versions/` | `~/.local/share/claude/versions/` |
| `XDG_STATE_HOME` | `$XDG_STATE_HOME/claude/` | `~/.local/state/claude/` |
| `XDG_CACHE_HOME` | `$XDG_CACHE_HOME/claude/` | `~/.cache/claude/` |
| `CLAUDE_CONFIG_DIR` | `$CLAUDE_CONFIG_DIR/.claude.json` | `~/.claude.json` |

Because Tomasz has `XDG_DATA_HOME` set, his downloaded versions are in `$XDG_DATA_HOME/claude/versions/`. The same logic applies to lock files, staged downloads and the global config file: when the matching variable is set, the redirected path is the one to inspect.